**`ttlMs` in MCP's `ListPromptsResult`**

`ttlMs` is a required number in `ListPromptsResult`, the result of a `prompts/list` request in the Model Context Protocol (MCP) specification, version 2026-07-28. It is a hint from the server indicating how long the client MAY cache the response before re-fetching it. The unit is milliseconds, so a value of 600000 corresponds to ten minutes. Its semantics are analogous to the max-age directive of HTTP Cache-Control.

```json
"ttlMs": 600000
```